**Surely any wait between turns erodes the advantage of the 5-minute cache? Our reviewers take a couple of minutes to reply.**

Waits that short did no damage in Anthropic's measurement. On September 24, 2026, it ran a 20-issue triage job on Claude Sonnet 5.5 with a 2-minute pause before every turn. The 5-minute prompt cache setting cost 21% to 24% less than the 1-hour setting in each of the three runs.

That is close to the gap expected with no pauses at all, about 20%, which the 1-hour setting's higher write price predicts. On Claude Sonnet 5.5, the list price of a 1-hour write is $4 USD per million tokens, against $2.50 USD for a 5-minute write.